**When an open tag key runs out of new values**

A tag key for Claude projects that accepts any value still has a cap on how many different unlisted values it can take. After the cap is reached, a value the key has had before remains usable, and so does a different tag key. An owner can also convert the key to a list in claude.ai's settings and then add the wanted value. Update Project Tags, in the beta Admin API for eligible Claude Enterprise organizations, reports this condition as HTTP 400 `too_many_unlisted_tag_values`.